`zoom/videosdk-zoom-ui-toolkit-react-sample` is the React sample for Zoom's Video SDK UI Toolkit, a set of ready-to-use video components built on Zoom Video SDK. Three sibling repositories on GitHub follow the same naming pattern. `zoom/videosdk-zoom-ui-toolkit-angular-sample` covers Angular, `zoom/videosdk-zoom-ui-toolkit-vuejs-sample` covers Vue.js, and `zoom/videosdk-zoom-ui-toolkit-javascript-sample` covers Vanilla JS. All four appear in the UI Toolkit reference of the Zoom plugin in anthropics/knowledge-work-plugins.